**Q: Our WAF is rejecting Claude's requests to our MCP connector. Do I really have to switch the whole firewall off?**

No, there are two narrower fixes. The first is to allowlist Anthropic's published outbound IP range in your web application firewall (WAF) or CDN configuration. claude.ai connectors run on Anthropic's infrastructure, so that is where the traffic originates, and the current range is listed on Anthropic's IP address reference page. The second is to exempt your MCP and OAuth paths from whichever rule is doing the blocking. If you go with the exemption, include the OAuth paths and not just the MCP endpoint. During the next Connect attempt in Claude, check your edge or CDN logs again for `403` or `429` responses that your application didn't produce.